Batches, threads, compaction and Managed Agents have something in common on Claude Platform: a declined request can surface in any of them. The reply that Claude gives when it declines is called a refusal response, and it carries its own set of fields. A team that builds on one of these four features should plan for refusals there. Anthropic's reference material covers what the fields are, the point at which a refusal arrives, and the way each feature presents it.